A first request, the one that opens a Claude API conversation, replays no `thinking` blocks by definition, because no assistant turn exists yet. It therefore cannot show a break in preserved thinking, the check on models such as Claude Fable 5.1 that compares replayed blocks with the `system` prompt, `tools` and prior messages. The same blind spot applies to a harness (the application's request-building code) that strips thinking before sending: with the blocks removed, the check has nothing left to verify.